The deprecation rules in the `CLAUDE.md` of `anthropic-sdk-typescript` cover renames, removals and behavior changes. After a rename or removal, the old name stays as a deprecated alias, and the deprecation names its replacement. A behavior change that users could depend on waits for either a deprecation cycle or the next breaking release, defined as a major version, or a minor version below 1.0. Anything that was never released gets no deprecated alias and is just renamed.